Claude Tag is the Anthropic product that puts Claude inside an organization's Slack channels, with access governed by admins. A person in a channel tags `@Claude` into a problem and hands it work, and Claude returns the results in the same thread. By default, anyone in the paired Slack workspace can do this, although an Owner can restrict who may use it. The product is offered on Team and Enterprise plans on Anthropic's first-party service.